**After submission: finding, watching, stopping and reading a batch in Go**

Creating a Message Batch with the Claude Go SDK starts asynchronous work on a set of Messages API requests. Most batches complete within 1 hour, the maximum is 24 hours, and results stay available for 29 days after creation. Four operations cover that period.

*Finding.* A program that has lost track of its batch IDs can enumerate them. `ListAutoPaging` is given a context plus `anthropic.MessageBatchListParams`, and no ID:

```go
iter := client.Messages.Batches.ListAutoPaging(ctx, anthropic.MessageBatchListParams{Limit: anthropic.Int(20)})
```

Each `iter.Next()` advances, `iter.Current().ID` reads the identifier, and `iter.Err()` is inspected after the loop.

*Watching.* `Get(ctx, batch.ID, anthropic.MessageBatchGetParams{})` is repeated until `ProcessingStatus` equals `anthropic.MessageBatchProcessingStatusEnded`.

*Stopping.* A batch that is no longer wanted is canceled, and the error is tested before the returned value is used:

```go
canceled, err := client.Messages.Batches.Cancel(ctx, batch.ID, anthropic.MessageBatchCancelParams{})
if err != nil {
    log.Fatal(err)
}
fmt.Println(canceled.ProcessingStatus)
```

The printed status is `"canceling"`.

*Reading.* `ResultsStreaming(ctx, batch.ID, anthropic.MessageBatchResultsParams{})` delivers results in any order, each tagged with its `CustomID`. Successful requests match `anthropic.MessageBatchSucceededResult`.

All the names above belong to the standard service. A batch that needs a beta feature is handled through `client.Beta.Messages.Batches`, and there the watching and reading steps use twin types:

| Step | Standard batch | Beta batch |
|---|---|---|
| Poll | `MessageBatchGetParams` | `BetaMessageBatchGetParams` |
| Request results | `MessageBatchResultsParams` | `BetaMessageBatchResultsParams` |
| Match a success | `MessageBatchSucceededResult` | `BetaMessageBatchSucceededResult` |